**Compacting long conversations on Claude models with preserved thinking**

On models with preserved thinking (Claude Fable 5.2, Claude Mythos 5.2, Claude Fable 5.1, Claude Mythos 5.1, Opus 5.5 and later, Sonnet 5.5 and later, and Claude Haiku 5.5), the `signature` on each `thinking` block records the conversation that produced it: the top-level `system` prompt, the `tools`, and every earlier message. The Claude API recomputes that record from each request and requires a match. Shortening a conversation therefore needs care, because rewriting earlier turns invalidates the reasoning that follows the edit.

The preferred tools are server-side: compaction, which replaces older history with a summary, or context editing, which clears content such as old tool results. The check compares the conversation as the client sent it, so threshold compaction and context editing performed by the API are not edits. After a threshold compaction block, the check on `messages` starts over, but `system` and `tools` remain under the check.

Server-side compaction accepts an `instructions` parameter that holds your own summarization prompt. The two kinds of compaction treat earlier reasoning differently on these models. Threshold compaction given custom `instructions` writes its summary without seeing the earlier thinking. The summarizer in on-demand compaction (beta `compact-2026-09-04`) always reads that thinking.

Model choice differs too. Threshold compaction uses whichever model the request names. An on-demand compaction request may name a different supported model, with one condition attached: the thinking in kept turns stays valid only when every compaction request made since that thinking was produced ran on a model with preserved thinking.